**Q: Full list of interface languages for Claude on web and desktop?**

A: There are 11 options for the display language, meaning the language of the app's interface, in the Claude web and desktop apps:

1. English
2. French
3. German
4. Hindi
5. Indonesian
6. Italian
7. Japanese
8. Korean
9. Portuguese (Brazilian)
10. Spanish (Latin America)
11. Spanish (Spain)

Spanish accounts for two of the 11 entries. This list covers the interface only. Conversations aren't limited to it, since you can chat with Claude in any language and it will answer in the one you write in.